**Punycode entries in Managed Agents domain lists**

`allowed_domains` and `blocked_domains` in Claude Managed Agents (beta) take ASCII domains only, for `web_search` and `web_fetch` alike. An internationalized domain name goes into either list in its `xn--` (Punycode) form. This is stricter than the Messages API web tools, which accept Unicode entries while recommending against them. A domain with non-ASCII characters breaks a format rule in Managed Agents, and the API rejects the request with a 400 `invalid_request_error` that names the list and the entry's zero-based position.